**Q: Someone invited me to a Claude artifact by email and I accepted. I closed the tab. How do I get back to it?**

Open the link in the invitation email again. That email came from Claude and shows the address of the person who invited you and the access you were given, so it is worth keeping. The other way to return is to bookmark the artifact in your browser while you have it open.

An accepted invitation to a Claude artifact doesn't expire, unlike a pending one, which lapses after 30 days. You do lose access if someone removes you or the artifact is deleted. Inviting people to artifacts by email is a beta feature.